**Where an event can be sent**

Reading events works at two levels in Claude Managed Agents (beta), but sending works at just one. Both a session and a session thread let a client list events and stream them. Only the session accepts a sent event, so code looking for a send method on a thread's events finds none. In Python and TypeScript the call is `sessions.events.send`. For streaming, Go uses `Sessions.Events.StreamEvents` at the session level and `Sessions.Threads.Events.StreamEvents` at the thread level.

```python
# Python
client.beta.sessions.events.send          # session level only
client.beta.sessions.events.list
client.beta.sessions.threads.events.list
```